**Any way to hand my build number to the `spawn-runner` hook when I dispatch to a self-hosted environment?**

Yes, Claude Code has `--correlation-id <id>` for passing an ID along. Used with `--environment`, the flag that creates a cloud session on a self-hosted environment, it passes your ID to the `spawn-runner` hook as `CLAUDE_RUNNER_CORRELATION_ID`:

```bash
claude -p "Run the build" --environment ccpool_abc123 --correlation-id build-4821
```

In this command the hook receives `build-4821` under that name. Watch the version: `--correlation-id` requires Claude Code v2.1.328 or later, which is newer than the v2.1.224 minimum for `--environment` itself. An install that can already dispatch to your environment may still need an update before this flag is available.